**Risk detection: what does it look for, and what do I get back?**

*Self-hosted Claude Managed Agents. Is it just a pass/fail flag?*

You get more than a flag. Risk detection is the feature in which Claude reviews your agents' sessions on a self-hosted Claude Managed Agents server, and it covers a number of risk categories. Among them are data exfiltration, credential misuse, prompt injection, and sandbox escape.

Every finding it produces has three parts:

- what the agent did,
- the evidence for it,
- a recommended fix.

That means a finding gives you both something to verify and a suggested way to address the problem.